**Q: Which kinds of Claude work actually get counted against a project in Enterprise spend reports?**

With project tags on Claude Enterprise, spend is reported by project for:

- Chat in a project.
- The unified chat and Cowork experience in a project.
- Cowork tasks on your computer, on Claude Desktop 3.6556.1 or later, when you pick one project for the task.
- The new version of projects (beta), with limits.
- Claude Code in your terminal or on desktop, but only after you set the project for Claude Code.

The Claude Code case also has version requirements: Claude Code 2.1.305 or later (2.1.318 for the new version of projects), or Claude Desktop 3.6556.1 or later.